**Q: My MCP server opens a new database connection on every call, which feels wasteful. Where do I set one up once and close it when the server stops?**

Use lifespan management, the FastMCP mechanism for resources that persist across requests. FastMCP is the high-level framework in the official MCP Python SDK. The Python guide in Anthropic's mcp-builder skill (anthropics/skills repository) shows this pattern:

```python
from contextlib import asynccontextmanager

@asynccontextmanager
async def app_lifespan():
    db = await connect_to_database()
    config = load_configuration()

    yield {"db": db, "config": config}

    await db.close()

mcp = FastMCP("example_mcp", lifespan=app_lifespan)
```

The code before `yield` connects to the database and loads the config. The yielded dict makes both available to all tools, and the code after `yield` cleans up on shutdown. Passing `lifespan=app_lifespan` to `FastMCP` registers the function with the server.